Calling the Claude API directly is not a requirement for getting tool input fragments as they are generated. The same Messages API capability covers all models on Amazon Bedrock, Amazon Bedrock (bedrock-runtime) and Claude Platform on AWS. It is likewise present on Microsoft Foundry and on Claude Models on Google Cloud, in the Anthropic managed and Google managed offerings alike. On every one of these platforms the capability goes by the name fine-grained tool streaming.